An application that uses `claude-opus-4-5-20251101`, `claude-opus-4-6`, `claude-opus-4-7`, `claude-opus-4-8`, `claude-opus-5`, `claude-opus-5-5` or `claude-opus-5-6` can intercept and modify its requests and responses inside the Anthropic SDK. So can one that uses the Haiku models `claude-haiku-4-5-20251001` and `claude-haiku-5-5`, or the Sonnet models `claude-sonnet-4-6`, `claude-sonnet-5`, `claude-sonnet-5-5` and `claude-sonnet-5-6`. All of these Opus, Sonnet and Haiku models are supported by the feature called SDK middleware.